An investor reviewing a small biotech's pitch wonders how long its miniature binding protein would stay in the bloodstream, and whether attaching something to it changes the answer.

The developability reference of the Binder Gauntlet skill, published in anthropics/life-sciences, ties the expected duration to the format of the molecule. According to that reference, a bare binder under 30–50 kDa is subject to renal filtration (clearance through the kidneys) and has a half-life of minutes to hours. A format that binds albumin lasts days. An Fc format lasts days to weeks.

These are half-life classes implied by format, and the reference warns against claiming pharmacokinetics derived from the sequence. The investor's useful question is therefore which format the company intends, since an unfused small binder falls in the shortest class and an Fc fusion in the longest.